**Skill sharing on Claude Team and Enterprise plans**

Skill sharing lets you pass a saved Claude skill, which packages your process for a task, to colleagues. It is available on Team and Enterprise plans, unless it is turned off for your organization. A lawyer who saved `nda-first-review` can share it with the other reviewers, who can then run it on their own NDAs and get reviews in the same format.